Listing the memories in a Claude Managed Agents memory store on Claude Platform on AWS is not covered by `ListMemoryStores`, which authorizes only `GET /v1/memory_stores`. For `GET /v1/memory_stores/{id}/memories` and `GET /v1/memory_stores/{id}/memory_versions`, and for fetching a single memory or version by ID, IAM checks `GetMemoryStore`. Read access does not extend to redaction. A call to `POST /v1/memory_stores/{id}/memory_versions/{id}/redact` is a write, in the same group as creating, updating or deleting a memory, and that group requires `UpdateMemoryStore`.